**Ending repeated prompts for the same command**

Being asked again about a command that was already approved is the default behavior in Claude Code, because an approval covers only the session in which it was given. To keep an approval across sessions, a developer can choose "always allow" when the prompt appears or manage the rules interactively through `/permissions`. The same result can be set in a file, by adding the command's pattern in `.claude/settings.json` under the setting named `permissions.allow`.